**Q: How do I get live info, like my current branch, into a Claude Code skill?**

Use dynamic context injection. In the skill's SKILL.md file, write an exclamation mark followed by a shell command in backticks, and live data from that command is injected before the skill runs. The skills reference in the claude-code-setup plugin gives this example:

```yaml
## Current State
- Branch: !`git branch --show-current`
- Status: !`git status --short`
```

The first line supplies the current git branch, and the second supplies the short working-tree status. Other example skills in that reference rely on the same syntax. The `pr-check` skill injects the output of `gh pr diff` and `gh pr view`, and `release-notes` injects the last tag with `git describe --tags --abbrev=0`.